**Q: Need the sha256 for the Helm chart in Claude Enterprise MCP tunnel 3.0.0. The chart itself, not the containers.**

The Helm chart is named `tunnel`, and version `3.0.0` has this digest:

```text
sha256:0a37c8cdadc366611c92db24d0c13bb616484d036acf7454b1d275fe9d92aa17
```

This value belongs to the chart alone. The two images in MCP tunnel release 3.0.0 for Claude Enterprise, the proxy image `tunnel-gateway` at `v1.0.0` and the tunnel client image `tunnel-client` at `v0.4.9`, each have a separate digest. Chart `3.0.0` was released December 15, 2026, as the first published release of Helm chart 3, and its version is the one under which the whole release is listed. Verify the release before you deploy it.